Knowing which inputs are fixed and which vary does not finish a Claude API prompt caching job. The developer still confirms that the prompt renders its steady parts before its changing parts. Next, `cache_control` breakpoints go where one level of stability gives way to another. Last comes a search of the code for anything that alters the prefix unnoticed, for example a timestamp or reordered JSON keys. That final check is the audit for silent invalidators.